# Retrospective: why our research agent left a hand-written loop

**Background.** Our market-research agent reads material, runs scripts and drafts a report over many steps. Claude Platform, which provides programmatic access to the same Claude models used in claude.ai and Claude Code, supports two approaches to such an agent: your own loop on the Messages API, or Claude Managed Agents running the loop, tools and sandbox. We began with the first.

**What we owned on the Messages API.** We wrote the tool loop, the code that repeats tool calls until the task is finished. We managed the conversation history. We also supplied the sandbox where scripts ran, because the Messages API expects developers to bring their own.

**What changed with Claude Managed Agents.** Anthropic now runs the tool loop and handles multiagent orchestration. Sessions hold the history and the files. For the sandbox we had two options, a Linux container hosted by Anthropic or a self-hosted sandbox, and we took the hosted container.

**Model choice.** Not knowing which model fit, we followed the standard recommendation and started with Claude Opus 5.6 (`claude-opus-5-6`), which is designed for complex projects like long-running agentic coding and knowledge work. Our rule for upgrading is written down: if our evals on Opus 5.6 at higher effort keep falling short, we move to Claude Fable 5.2 (`claude-fable-5-2`), the most capable Claude model, intended for demanding reasoning and long-horizon agentic work.

**Note for readers elsewhere.** Before picking either Opus 5.6 or Fable 5.2, an organization on zero data retention should review the data retention requirements.